A developer who builds on Managed Agents with a supported model, such as Claude Sonnet 5.6, always has reasoning between tool calls enabled, because that product sets adaptive thinking itself. Someone who calls the Messages API with the same model finds the behavior on by default, again as a component of adaptive thinking. "Always on" describes the first product and "on by default" the second. The behavior in both cases is named interleaved thinking.